**Q:** We've got an internal inventory lookup and, separately, a vendor's MCP server. I figured I'd register both as custom tools in Claude Managed Agents and Anthropic would host and run them. Right?

**A:** Neither half of that is right. Claude Managed Agents (beta) does support custom, user-defined tools alongside its built-in ones, but your application runs them. For the inventory lookup, Claude emits a structured request, your code performs the operation separately, and you return the result so Claude can carry on with the task.

The vendor's server takes a different route. Tools that come from an MCP server reach the agent through the MCP connector instead of through custom tool definitions. Define the inventory lookup as a custom tool and attach the MCP server with the connector.